**The setup wizard on the Bedrock direct path**

`/claude-for-msft-365-install:setup` creates two AWS resources when Claude for M365 is deployed on the Bedrock direct path, where the Office add-in authenticates via Microsoft Entra ID and calls Amazon Bedrock directly. The first is an IAM OIDC identity provider that trusts Entra ID tokens. The second is a role holding the `bedrock:InvokeModel` and `bedrock:InvokeModelWithResponseStream` permissions, with a trust policy scoped to the Claude add-in's application ID. The wizard also generates the add-in manifest and handles Azure admin consent.